Mojo — Pocket Capture, a connector in the Claude marketplace for field lead capture, is able to propose new capture forms and new capture points. According to its listing, it never creates anything on its own. Each proposal arrives in Pocket Capture as a draft, the user reviews and approves it, and nothing goes live until the user says so.